Keeping the certificate authority (CA) key away from a Claude Enterprise MCP tunnel deployment costs some manual work. You set up a CA dedicated to the purpose, issue the certificate for the `mcp-proxy` proxy, and renew that certificate yourself. Under either of the other two options, your own CA or a setup token, the key is in the deployment. The option that avoids this is listed first and is called "Your own server certificate"; the Owner skips the setup token step when it's chosen.